The saas-msa-review skill in Anthropic's commercial-legal plugin does not continue when the playbook for the company's side of the deal, sales or purchasing, is marked `[Not configured]`. In that case it tells Claude to stop and have the user run this command before the SaaS review can proceed:

```
/commercial-legal:cold-start-interview --side <side>
```